Claude's running sessions in Slack can end when an administrator alters how Claude acts around guests. A channel-level edit puts that channel's sessions at risk, and a workspace-level edit reaches every channel inheriting the value. The setting involved is the guest policy, written `guest_policy` in the Claude Tag API (beta, available only to Claude Enterprise organizations).